Claude Fable had two effects at Jane Street that Anthropic's case study on the firm states directly. It enabled the firm's AI agents to take on longer, multi-step tasks, and it cut the time it takes to run experiments and test new financial tools. The case study ties the time savings to the firm's business, since Jane Street's edge depends on research speed.